To speed up reconciliation, a user can review bank-match suggestions within a Claude conversation. Three tools deal with bank matches, namely `list_bank_match_suggestions`, `create_bank_match` and `get_bank_match_status_counts`, while `list_bank_transactions` and `get_bank_transaction` deal with bank transactions. These five banking tools come with DualEntry, the accounting plugin whose Claude marketplace listing makes the reconciliation claim.